**Q: I'm new to Zoom event subscriptions. What has to be set up on the Zoom side and in my client before events will arrive over a WebSocket?**

The WebSockets preflight runbook in the partner-built Zoom plugin for Claude (anthropics/knowledge-work-plugins) splits this into two checks.

On the subscription side, confirm that the event subscription was created with the WebSockets delivery type, and that the event types you need are both selected and saved.

On the client side, use the exact WebSocket URL shown in the Zoom subscription config, and attach the access token as the protocol or headers require.

The runbook's decision tree ties back to these settings: a wrong URL or subscription config issue can cause a refused or closed connection, while wrong event selection can leave you connected with no events.